DeepsearchQA results in Anthropic's evaluation published on February 17, 2026 improved for both tested models when dynamic filtering was used. Dynamic filtering has Claude write and run code to filter search results before they reach the context window. On this benchmark of research queries with many correct answers, the F1 score, which balances precision and recall, rose from 52.6% to 59.4% for Claude Sonnet 4.6 and from 69.8% to 77.3% for Claude Opus 4.6.